**The `opentelemetry-0_33` feature of the `anthropic` crate**

The `anthropic` crate, Anthropic's SDK for Rust, is added with a Cargo feature when it is used for OpenTelemetry tracing. That feature is named `opentelemetry-0_33`, with a hyphen after `opentelemetry` and an underscore between the digits `0` and `33`. It is passed through the `--features` flag:

```bash
cargo add anthropic --features opentelemetry-0_33
```

Tracing lets the SDK emit a span for each request it sends and each tool use that the tool runner runs.